"AI's impact and your discipline" is a Claude Academy lesson that supplies educators with frameworks for analyzing how AI affects their field. It sorts disruptions into two kinds: some are opportunities to leverage, and others are problems to solve. According to the lesson, which sits in the teaching AI Fluency course, the educator's own expertise is what determines the category a given disruption falls into.